Amara is working through the Claude Academy course "Building with the Claude API" in the evenings. She has run a command in her terminal to test her Python MCP server and wonders where the testing interface is supposed to appear, since nothing popped up on screen.

The MCP Inspector, included in the Python MCP SDK, lives in the browser. The command is:

```bash
mcp dev mcp_server.py
```

As the course describes it, this starts a development server on port 6277 and gives a local URL. Opening that URL loads the MCP Inspector dashboard. One caution applies: the course's pictures and video show version 1 of the inspector, while `mcp dev` now starts version 2, which needs Node.js 22.19 or later. Her screen will therefore differ from the course's images in several places.